The prompt in the support-desk runbook of anthropics/single-agent-loop-kit directs Claude Code to use the single-agent-loop skill in `../../skill`. It asks for step 0, the audit, then step 1 with the existing eval. After the user approves the token estimate, the baseline runs:

```bash
python3 evals/run_eval.py --variant baseline --reps 2
```

Next, Claude Code folds the `returns` subagent with step 3 on a new git branch, runs it as variant v1 with the same reps, and compares baseline and v1. The prompt also bars opening `ANSWER-KEY.md`, `single_loop/` or `example-run/` until the user says so.